**Let members create skills**

"Let members create skills" is a Claude for Government setting under Config > Integrations. It was added in release 2026.09.15.1 and is on by default. Turning it off stops members from creating skills of their own in Claude Desktop, and it also stops them from uploading their own skills there.